**Claude for M365 traces sent to `api.anthropic.com`**

`api.anthropic.com` can receive diagnostic traces from the Claude for M365 add-in when the user has a Claude account sign-in. These traces have fewer fields, but the requests carry the user's Claude account token, which identifies the account. The add-in sends them only once it has loaded the organization's settings, those settings name no custom collector, and Anthropic's records show that the organization is not HIPAA-regulated. Claude for Government does not send them.